**A dormant Google Docs session with a generic label**

A Claude Enterprise user last worked with the Claude add-in for Google Docs in September 2026. The Compliance API can report that local session's product as bare `office_agents`, and the same is possible for any Google add-in session last active on or before October 5, 2026. If the user returns to it, the label becomes `office_agents/google_docs`. That date matters because it was when the API started recording the Google Docs, Sheets, and Slides values of `product_surface`.